When a credential held by a local Model Context Protocol (MCP) server leaks, you want the damage to stay contained and the credential to be revocable. Sharing one personal broad-scope token among several servers works against both goals, so it should never be done. A server that works on a single repository, for instance, can use a fine-grained access token limited to that repository instead of an account-wide one. The practice is narrow token scoping: one token per server, at the smallest scope that still does the job.